**SDK call still demands a beta header I thought I sent**

*Using Anthropic's Python SDK with Claude Opus 5.5. I added `prefix_mismatch_behavior: "drop_block"` to get past a rejected thinking block, and the error keeps asking for a header. Is my value wrong?*

An error that still asks for the header means the header didn't arrive, so check how the request is sent. In Anthropic's SDKs, this setting goes through the beta Messages method, with the beta `thinking-binding-controls-2026-08-01` passed in the call. As an HTTP header, it reads `anthropic-beta: thinking-binding-controls-2026-08-01`.

The setting itself lives at `thinking.block_binding.prefix_mismatch_behavior`, with `thinking.type` set to `"adaptive"`. Once both reach the API, the request succeeds, and its `input_transformations` array lists each invalid thinking block that was dropped.